Issue prioritization confusion is an edge case in Claude ticket routing that arises when a customer presents multiple issues in a single interaction. The classifier might then have difficulty identifying the primary concern. The solution is to clarify how intents (the categories of customer request) are prioritized, so that Claude can better rank the intents it extracts and identify the main one.